A library makerspace volunteer is planning a Saturday session with a dozen handheld kits and wonders how much hands-on fiddling each visitor will face during setup once the device is connected.

With the cwc-makers plugin for Claude Code, which onboards the Code-with-Claude Makers Cardputer kit, there is one physical step in the onboarding: pressing the download-mode button on the back of the M5Stack Cardputer-Adv. Claude walks the user through that press.

Each visitor connects the device over USB-C and types `/maker-setup`. Claude does the software work, cloning `moremas/build-with-claude`, detecting the device, flashing UIFlow 2.0 firmware and installing the Claude Buddy + Hello + Snake app bundle. The volunteer can tell visitors in advance that the button they will need is on the back of the Cardputer-Adv.